Being on a Claude Enterprise plan or on the Claude Platform, and being an eligible organization there, is what opens access to encrypting certain Claude data with a key the organization provisions and controls. The feature that these organizations may turn on is called customer-managed encryption keys, or CMEK. It is a choice and not a requirement, since Anthropic provides default encryption to organizations that do not enable it.